Accumulated caution is the buildup of cautious instructions that past sessions leave in memory, notes and instruction files. Claude Fable 5.2 can follow those instructions closely and request approval that is not needed. Anthropic's early testing showed this mostly when several agents worked together. The remedy is to remove outdated instructions from the agent's context, for example by deleting an old "never retry" note from memory once it stops being relevant.